"Building with Claude on Google Cloud", a session at Code w/ Claude 2026, names the tools for its live build in its description. Claude and Google Cloud are the two that appear in the title, and the presenters say they will use them "alongside subagents, MCP servers, and custom skills." These are the tools with which the session's feedback app is to be built.